Frequent peaks close to 128 workflow agents at once are the signal to check the hardware behind self-hosted Claude Managed Agents. Give every server 8 GiB of memory and 4 vCPUs, and raise the memory to 9 GiB if you use the Files API. This recommendation concerns dynamic workflows, a beta feature that lets an agent's script start many agents and combine their results. The 128 ceiling is per server and holds while `scheduler.max_concurrent_turns` keeps its default value.